**Curious about the mechanics: does anything from a tool search stick around between API calls?**

Nothing does. Anthropic runs Claude's tool search tool server-side, and on each call it searches the tool definitions from that request in memory. After the response, nothing is stored. You send the full definitions, deferred ones included, in the `tools` array on every request.

On data retention, the feature is eligible for zero data retention (ZDR). That eligibility has an exception: restrictions apply to Covered Models, so it shouldn't be read as unconditional for every model that supports tool search.